Server tools may execute again, and appear on the bill again, when a refused Claude Messages API request is retried on another model with no token attached. This can happen even to code that sends the `fallback-credit-2026-07-01` beta correctly, because some refusals come back with nothing to redeem. Retry logic can detect the case by checking the refusal's `stop_details` for the value that would discount the retry, the fallback credit token.